Marcus can't start his reporting work until a teammate's schema migration moves forward, so he reloads its GitHub page every twenty minutes.

Claude Tag can do the watching. It subscribes to a pull request and posts in the Slack thread when it updates, whether Claude opened that pull request or a person did. In a channel where an admin granted the repository, Marcus writes:

```text
@Claude subscribe to PR #519 in acme/data-pipeline, the schema migration. When CI finishes or a review arrives, post here, and tag me if anything failed.
```

CI refers to the automated checks that run on the pull request. Claude reads the pull request's workflow runs and logs, so its post says whether the checks passed or failed. The subscription counts as standing work in Claude Tag, which Marcus can list or cancel later, for example when he no longer depends on the migration.